Claude Sonnet 5.6 (`claude-sonnet-5-6`) always has thinking on, and its default effort level is `medium`. The default effort is the level that applies when a request doesn't set one. Claude Sonnet 5.5 defaults to `high`, so the two models differ when effort is left unset. Developers who rely on that `high` default should test several levels on Claude Sonnet 5.6 and set one explicitly.